# Audit Checklist: Scope of AWS Federation Rules for the Claude API

A federation rule in Workload Identity Federation (WIF) decides which identity tokens can be exchanged for an Anthropic access token. Its `match` block should be the narrowest one that still fits the use case. Walk through each AWS rule in your organization with these checks.

- [ ] **No wildcard over IAM roles.** A rule for AWS STS web identity tokens with `subject_prefix` set to `arn:aws:iam::123456789012:role/*` admits every role in that account. Anyone able to assume any of those roles can then get a federated Anthropic token. Replace it with the full ARN, `arn:aws:iam::<account>:role/<role-name>`, and leave off the trailing `*` so the account's other roles stop matching.

- [ ] **Account ID checked separately.** The token's `https://sts.amazonaws.com/` claim contains an `aws_account` field. Matching it with a CEL `condition` adds a second check that guards against a misconfigured prefix.

- [ ] **EKS subjects spelled out.** For rules that accept Kubernetes-projected tokens from EKS pods, expect an exact `system:serviceaccount:<namespace>:<name>` value, with no `*` after `system:serviceaccount:`.

- [ ] **Namespace wildcards justified.** The trailing `*` in a value such as `system:serviceaccount:inference:*` makes it a prefix match. Accept it only if all service accounts in `inference` are meant to map to one Anthropic service account.

- [ ] **Environments kept apart.** Production, staging and development workloads should have distinct rules. A single prefix stretched to cover all three is a finding.

Sample finding and fix:

| Found | Change to |
|---|---|
| `arn:aws:iam::123456789012:role/*` | `arn:aws:iam::123456789012:role/inference-worker` |
| `system:serviceaccount:inference:*` (only one service account calls Claude) | `system:serviceaccount:inference:inference-worker` |